**New to Claude Managed Agents here. My agent tried to use a tool and then the session just went idle. What is it waiting for?**

Look at the tool-use event that came before the idle. If it has `evaluated_permission === 'ask'`, the session is waiting for your client to decide whether the call may proceed. That field can appear on three event types: `agent.tool_use`, `agent.mcp_tool_use` and `agent.custom_tool_use`. When a call evaluates to `ask`, the session goes idle until it gets a decision, and you supply that decision by sending a `user.tool_confirmation` event with a `result` of `'allow'` or `'deny'`. Async tools differ: with them only the call itself waits, and the idle event might not arrive.